Someone has to run the environment that a Claude agent works in, and a team planning a project should know in advance who that will be. If the team runs its own infrastructure and writes its own agent loop, it is building on the Messages API. If it operates a process in which the agent loop and tool execution are provided, it is using the Claude Agent SDK. If Anthropic hosts the runtime on the team's behalf, the path is Claude Managed Agents.